**`timeout(Duration)` at client level and at request level in the Anthropic Java SDK**

`timeout` accepts a `java.time.Duration` in two places in the Anthropic Java SDK. On the client builder it becomes the default for all method calls. On `RequestOptions.builder()`, from `com.anthropic.core`, it covers the single Claude API call that receives the options. Here `params` is the request's `MessageCreateParams`.

```java
// Default for every method call
AnthropicClient client = AnthropicOkHttpClient.builder()
    .fromEnv()
    .timeout(Duration.ofSeconds(30))
    .build();

// One call
Message message = client
    .messages()
    .create(params, RequestOptions.builder()
        .timeout(Duration.ofSeconds(30))
        .build());
```

A whole-request value such as 30 seconds also ends any stream that runs longer.